**Q: If I distribute my modified version of a GPLv3 program as source code, I gather the whole thing has to be GPLv3, however I split up the packages. True?**

True. Section 5 of GPLv3 requires you to license the entire work, as a whole, under GPLv3 to anyone who comes into possession of a copy. The license then applies to all its parts regardless of how they are packaged.

Section 5 also applies section 4's terms for verbatim copies and adds notice requirements. The work must carry prominent notices that you modified it, giving a relevant date, and prominent notices that it is released under the license and any conditions added under section 7. The text is reproduced in THIRD_PARTY_NOTICES.md in anthropics/skills, where GPLv3 is the license for FFmpeg 7.0.2.